Payoff timelines, growth projections, budget breakdowns and scenario comparisons are the kinds of interactive chart that a user can see appear directly inside the chat when a personal finance agent has numbers to show. The app that renders them inline is the finance assistant quickstart built on Claude Managed Agents and CopilotKit, kept in `managed-agents/copilot-kit-ag-ui` of anthropics/claude-quickstarts.